`httpx` and `authlib` are the two packages that the Python examples for Sign in with Claude (a Claude Platform beta) require. They are there because no SDK covers `auth.claude.com`, so the back end talks to it directly over HTTP. `authlib` contributes the function that turns a PKCE code verifier into its `S256` code challenge:

```python
# Needs httpx and authlib
import httpx
from authlib.oauth2.rfc7636 import create_s256_code_challenge

AUTH = "https://auth.claude.com"
```